**Why Opus 5 fast mode falls back to standard speed for a Console organization**

A Claude Console organization may find that Claude Code answers at standard speed on Claude Opus 5 even though an admin has enabled fast mode. One cause is that each fast request on that model runs into the fast mode rate limit, and so drops to standard speed, until the organization has been granted access. What is missing in that case is provisioned fast mode access, which Console organizations need for Opus 5, a model whose fast mode is a research preview.